Eleven hand-written tool schemas in, the engineer behind a grant-application helper for nonprofits is still adding more: one to load a URL, one to click, one to capture the screen, one to list what is on the page.

Claude Platform already defines these actions in the browser use tool, an Anthropic-defined client toolset. A toolset is one entry in `tools` that expands into many individual tools, called member tools. The single entry `browser_toolset_20260801` gives Claude 27 members by default, among them `navigate`, `read_page`, `left_click`, and `screenshot`. Four more become available when optional members are enabled.

```json
{ "type": "browser_toolset_20260801" }
```

That entry replaces the custom schemas in the Messages API request. The code that carries out the actions is still needed: because this is a client toolset, the grant helper runs every member call against its own browser automation.